The value-creation-plan skill, published in Anthropic's anthropics/financial-services repository, lists five margin expansion levers. Pricing optimization covers price increases, mix shift and bundling. COGS (cost of goods sold) reduction covers procurement savings, supplier consolidation and automation. OpEx (operating expense) optimization covers overhead reduction, shared services and offshoring. Technology investment covers automation, systems integration and data analytics. Scale leverage is fixed cost leverage as revenue grows.